**Which settings key makes Claude Code auto-connect to Remote Control?**

*I manage my dotfiles in git and would rather edit JSON than click through `/config`.*

The key is `remoteControlAtStartup`. Set it to `true` and interactive sessions connect to Remote Control automatically, so you can continue them from claude.ai/code or the Claude mobile app. For your own setup, put it in user settings at `~/.claude/settings.json`:

```json
{
  "remoteControlAtStartup": true
}
```

For terminal sessions, the location of the key decides the outcome. From user settings, auto-connect turns on unless a settings source with higher precedence has the key set to `false`. Location matters in other ways as well: Claude Code ignores a `true` placed in project or local settings, for example.